Switching on HIPAA coverage in an interface does not mean that the interface is itself covered. This distinction applies to the Claude Console. An eligible organization can enable HIPAA readiness for the Claude API from Console settings, and that path is supported. Processing protected health information (PHI) through the same Console interface is a separate matter, and HIPAA readiness does not cover it. The arrangement applies to eligible features of the Claude API at `api.anthropic.com`.